**Never populated, or really zero?**

A field the customer never populated is far more common than a part with genuinely zero production, though the latter is possible, and most systems fail to keep zero and absent apart. Readers make a similar slip: when an "open maintenance work orders" line is missing, they conclude there is no open maintenance, not that it could not be seen. Anthropic's Claude for Manufacturing plugin tells its skills to state which case holds every time, in the guidance "Absent is not zero, and stale is not current."